The Agent SDK Dev plugin's listing on the Claude plugin marketplace showed an install count of 66,631. Agent SDK Dev, subtitled the Claude Agent SDK Development Plugin, is a development kit for building Claude Agent SDK applications in TypeScript and Python. The figure appeared in the "Installs" field of the listing, next to a link for viewing the plugin's source.